"Call out the goals and non-goals" is an instruction to give Claude Cowork when it drafts a PRD (product requirements document). Goals are what is in scope, and non-goals are the things the team decided not to do. Listing both keeps scope honest, because in review the excluded items carry as much weight as the included ones. The user should still read both lists against what they said in Cowork's interview before sending the draft on.